**Decision guide: which file to change after a part passes**

In Anthropic's "Ship Your First Managed Agent" workshop (anthropics/cwc-workshops), the learner does not edit files by hand. Once a part passes its check, the learner can ask the coding agent for an optional change, and the workshop's AGENTS.md names the file for each one. The commander is the incident commander agent, and investigators are the agents that each handle one on-call page.

- **To alter what the commander is told** (Part 1), change `prompts/commander.md`.
- **To alter how an investigator is briefed and what it hands back** (Part 2), change `prompts/investigator.md`.
- **To alter what the team already knows** (Part 3), change `memory-seed/*.md`.
- **To alter what the postmortem must contain and how it should look** (Part 4), change `skills/postmortem-report/SKILL.md`.

**What does the edit turn into?** The change takes effect on the next dashboard rerun or `check.py` run, and the result depends on the kind of file. An edited prompt becomes a new agent version. An edited skill folder becomes a new skill version. An edited `memory-seed/` becomes a freshly seeded memory store.

**Is a new session needed?** Yes, in all three cases. Sessions that are already running keep what they started with, so the change is visible only in a session started afterwards. For memory there is a related Claude Managed Agents fact in AGENTS.md: memory stores attach when a session is created, not later.